**Q: I've just added Invezgo to Claude and I'm staring at an empty chat box. What sorts of things can I type?**

The Invezgo connector's listing in the Claude marketplace gives four example prompts for this Indonesian stock market connector:

- "Who are the biggest shareholders of BBRI?"
- "Show foreign net buy for BBCA this week"
- "Which brokers accumulated TLKM over the last month?"
- "Summarize my portfolio performance"

The first three ask about market data for specific stocks, touching on shareholders, foreign flow and broker accumulation in turn. The fourth is about your own Invezgo account. Each one is written as an ordinary sentence, and the listing says that you can ask in plain English or Bahasa Indonesia.